By Thursday, a market researcher on a Claude Max plan has used 80% of her weekly limit: 50% on Fable models for survey analysis and 30% on other Claude models for emails and summaries. She wants to know exactly what she would get back before spending one of her launch top-ups.

A Fable limit reset, offered to eligible accounts for the Claude Fable 5.2 launch on November 9, 2026, treats the two limits differently. On the weekly limit, it returns only the usage spent on Fable models (Fable 5.2, Fable 5.1, and Fable 5) and leaves usage of other models where it is. She would drop from 80% to 30%. If her account has a five-hour limit, the reset refills that whole window, including usage spent on other models.

A reset can't be undone once used.